**Q: I'm halfway through my Claude Pro month. If I upgrade to Max today, I assume the switch only happens at my next renewal date?**

That assumption is mistaken. An upgrade from Claude Pro to Claude Max takes effect immediately, so you don't sit out the rest of your Pro billing period first. Once you log in to your Claude account, select "Upgrade to Max," choose the 5x or 20x usage tier and confirm, your Pro plan becomes a Max plan. Your usage moves to the Max limits at that moment too, which means you can begin working under the higher plan on the day you upgrade.